On claude.ai and in the Claude apps, Claude Haiku 4.5 runs with a system prompt, and that text is public. A developer who has chatted with Claude Haiku 4.5 in one of those products and wants to read the prompt in use there can find it in the Claude Platform documentation. Anthropic files it under the release notes, in the part devoted to system prompts, in the entry for Claude Haiku 4.5.